Rule R7, "Within-level progressive scaffolding", in the math reference of Anthropic's `k12-lesson-differentiation` skill has each worksheet sequence its problems with progressive cognitive demand. For the below level it sets a fade pattern for embedded scaffolds, the supports printed with a problem. Problem 1 is Scaffolded and has up to 2. Problem 2 is Guided and has up to 1. Problem 3 and later are Independent and have 0 embedded. The exit ticket is the Mastery check and has 0–1.